**Q: My task is all on websites: open a page, fill in a form, read the result. I was about to set up a full virtual desktop for computer use. Is that the right tool?**

For a task that stays inside web pages, Claude's browser use tool is the closer fit. It reads and acts on the page itself, and it needs no full desktop. Computer use through the Messages API works differently: Claude looks at screenshots of a desktop and decides what to click and type, and your program carries out those actions. Keep computer use for desktop software that has no MCP server, API or command line, and choose browser use for your form-filling job.